**Hi! I'm mapping out plugin marketplace events for Claude Enterprise. When exactly does the Compliance API Activity Feed log a marketplace being created, changed, or removed?**

There is one event for each:

- `marketplace_created` appears when the first upload creates the library marketplace.
- `marketplace_updated` has two triggers. It appears when the marketplace's default installation setting changes, and also when an administrator or owner starts a synchronization in claude.ai.
- `marketplace_deleted` appears when a marketplace is deleted in claude.ai along with its plugins.

For the deletion, expect only the marketplace-level event. The plugins that went with it produce no events of their own, so do not wait for a `claude_plugin_deleted` entry for each.